Version 1.11 of Terraform marks the lower bound for working with the official Anthropic provider, `anthropics/anthropic`, which is in beta. The reason is one specific feature: write-only secrets need Terraform 1.11 or later. This number refers to Terraform itself and is separate from the provider's own version, which the root module constrains with a line such as `version = "~> 0.3.0"`.